An invoice file that grew over a year often has dates in several formats, empty rows, comments typed into cells and uneven formatting. None of that has to be cleaned up before asking for a finance dashboard. The thing worth checking is whether every record has been gathered, though incomplete data can still be provided. Upload the spreadsheet as-is to Claude, which copes with those inconsistencies and organizes the data during the process.